**Save changes** plays a role before you remove a saved test user from a Linked billing app (Claude Platform OAuth, beta), but not after. If the **Settings** tab in the Claude Console has unsaved changes, click **Save changes** or **Discard**, because the Console blocks the removal until you do. Next, take the address off the **Test users** list and click **Remove** when asked. No further save is needed. Removal ends every connection to the app that the person approved.